**From an assigned ticket to a reviewable diff**

A diff ready for review, along with the context required to close the ticket, is what a Claude Code session leaves behind when it works an issue end to end. On the way there, Claude Code looks up the issue in the tracker, reads the ticket, finds the code involved, proposes a fix and runs the tests. The tracker must already be connected through MCP, which is configured once in `.mcp.json`. To start the sequence, ask "what's the top-priority issue assigned to me?" and follow it with "go ahead and fix it".